**Q: Can I archive an EFS customer's workspace today and sort through its files next week?**

No, sort through them first. On Claude Platform, when you archive a workspace linked to the user profile of an Enterprise Frontier Safeguards (EFS) customer, its files and message batch results aren't deleted, but afterward you can neither download nor delete them. Archiving can't be undone.

Before archiving, download the files and results that you need and delete those that you must erase. Don't rely on archiving as an instant cutoff for traffic either: it stops requests, though not always at once. When you're deleting the user profile, stop every request carrying the user profile ID yourself as the first step, ahead of the file cleanup.